A wait of several weeks is possible when a company applies through a software vendor's link for zero data retention or Enterprise Frontier Safeguards (beta) on its Claude requests, because Anthropic reviews each submission. Applicants need to be established organizations that public records let Anthropic verify. An applicant who sees the words "platform" or "partner" on screen should read them as meaning the vendor that sent the link. The site where all of this happens, and where Anthropic takes program applications, is the Verification Portal.